A summer intern at a growth-focused fund has worked out how much recurring revenue a target keeps from existing customers, but cannot tell whether the figures are impressive or worrying. The unit-economics skill in the private-equity plugin of Anthropic's anthropics/financial-services repository gives retention benchmarks for two measures.

Net retention (NDR), the percentage of beginning annual recurring revenue retained including expansion, is best-in-class above 120%, good above 110% and concerning below 100%. Gross retention, the same percentage excluding expansion, is best-in-class above 95%, good above 90% and concerning below 85%.

If the intern's target shows 115% net and 82% gross, the net figure rates as good while the gross figure rates as concerning. The skill says to always show both, because NDR above 100% can mask high gross churn when expansion is strong enough.